Retired Claude models are missing from the default output of the `anthropic_models` data source in the Anthropic Terraform provider, which returns only `active` and `deprecated` models unless told otherwise. Seeing them means naming `retired` in the optional filter argument, `model_lifecycle`. That filter is a list of strings holding at most 3 stage names, and a model passes when it is in any one of them. Passing `[]` is different from leaving the filter out, because no model matches an empty list.

```hcl
data "anthropic_models" "retired_only" {
  model_lifecycle = ["retired"]
}
```